**Which tools come with the Jump connector for Claude? Exact names, please.**

The Jump connector, listed in the Claude marketplace for advisors and financial professionals, provides nine tools:

```
jump_get_document_content
jump_get_meeting_content
jump_list_documents
jump_list_meetings_beta
jump_search_jump_contact
jump_search_meeting_participants
jump_search_meetings
jump_semantic_document_search
jump_semantic_meeting_search
```

Every name begins with `jump_`. Two of the nine are `get` tools, two are `list` tools, three are `search` tools, and two are `semantic` search tools, one named for documents and one for meetings. The tool for listing meetings carries a `_beta` suffix in its name. The connector as a whole is read-only, so none of these tools creates, changes or deletes anything in a Jump account.